A developer who needs Claude to search a large document collection, and who wants to spend less context on retrieval, has an alternative to traditional retrieval-augmented generation (RAG). RAG means fetching relevant material from a corpus and handing it to the model along with the question. One advanced variant ranks the candidate documents more efficiently while consuming less context than conventional RAG methods do. That variant is called summary indexed documents, and it is one of the strategies for improving performance when Claude works over big sets of legal documents.